# Practice exercises: deploying and retiring MCP tunnels

An MCP tunnel lets Claude Platform traffic reach MCP servers that run in a private network. The tunnel is created in the Claude Console, and software called the tunnel stack runs inside the network and dials in with the tunnel token.

**1. A company wants to run the tunnel stack on its Kubernetes cluster. What does it install with, and what must it do first?**

It installs the stack with the Anthropic Helm chart. Because MCP tunnels on Claude Platform are in research preview, it must request access before trying them.

**2. Put these archiving steps in order: (a) select Archive, (b) choose a workspace in the sidebar picker, (c) open the MCP tunnels page, (d) open the tunnel's row menu.**

The order is c, b, d, a. The person doing it needs the organization's admin role, and the result is permanent.

**3. An admin created a tunnel while the `research` workspace was selected and now has `sales` selected. Which workspace should step (b) use?**

It should use `research`. Tunnels are workspace-scoped, and a new tunnel belongs to the workspace selected in the Console when it is created.

**4. A week after archiving, the admin sets the tunnel list filter to All and sees the tunnel. Can the team point its stack at it again?**

No. Archived tunnels remain listed under the **Archived** and **All** filters, but the listing is only a record. The tunnel stopped accepting connections when it was archived, and that change cannot be reversed.